Right after creation, an app made for signing in with Claude can request an ID token, the person's email address, and the person's name, since `openid`, `email`, and `profile` start enabled. A refresh token takes extra setup in this beta feature. The developer first opens the app's **Permissions** tab and turns on **Offline access**. After that, the app can include `offline_access` in its request and receive a refresh token that represents the other requested scopes.